Project tag keys are not case-sensitive in a Usage and Cost Analytics API report request, while project tag values are. The returned rows display each key as it's stored, and that spelling may differ from the one in the request. Code that reads a value from a row therefore has to use the stored key. An Enterprise Admin API key with the `read:project_tags` scope can list the stored tag keys. These rules apply to the beta under `analytics-usage-cost-2026-08-24`.